**`GET /v1/organizations/analytics/cost` next to the legacy `cost_report`**

`GET /v1/organizations/analytics/cost`, in Claude's beta Usage and Cost Analytics API, goes beyond the legacy `/v1/organizations/cost_report`. It accepts every filter and also `1m` and `1h` buckets. Its `service_tier` is the actual tier, where the legacy report showed only `standard` or `batch`. Rows gain `list_amount`, the cost at list prices, and `requests`, which is `null` when grouping by `cost_type` or `token_type`. The `amount` string, in cents, now has six decimal places: `"123.450000"` in place of `"123.45"`.